**We build on Claude. How do we get listed in Claude Marketplace?**

Anthropic describes three routes into Claude Marketplace for those who build on Claude, one for each of the marketplace's categories:

1. List a connector or plugin built on MCP and Agent Skills.
2. Apply to list a Claude-powered product.
3. Join the Claude Partner Network to appear as a service partner.

The right route depends on what you offer. A connector or plugin takes the first route, and Anthropic specifies that it is built on MCP and Agent Skills. A Claude-powered product goes through an application. Appearing as a service partner comes through membership in the Claude Partner Network.